**I approved a call to my own `lookup_order` tool in Claude Managed Agents and nothing happened. Doesn't approving it make it run?**

Approval only grants permission. A custom tool runs in your system, so a call whose `evaluated_permission` is `ask` needs two things from you. First send the same `user.tool_confirmation` event that other tool calls take. Once you have allowed the call, execute the tool yourself and return its output in a `user.custom_tool_result`. In Python, where `event` is the `agent.custom_tool_use` event and `call_tool` is your own function, the missing step is:

```python
client.beta.sessions.events.send(
    session.id,
    events=[
        {
            "type": "user.custom_tool_result",
            "custom_tool_use_id": event.id,
            "content": [
                {"type": "text", "text": call_tool(event.name, event.input)}
            ],
        },
    ],
)
```

The confirmation takes the ID in `tool_use_id`, while the result takes it in `custom_tool_use_id`. Managed Agents is in beta.